**Why load balancers struggled with MCP over HTTP**

Terminating TLS and parsing a complete JSON body just to learn a tool name or region was the cost a load balancer paid to route Model Context Protocol (MCP) requests over HTTP. Gateways and proxies likewise needed deep packet inspection before choosing a route. The cause was that MCP placed every piece of routing information in the JSON-RPC payload. This friction motivated SEP-2243, created on 2026-02-04, which mirrors key payload fields into HTTP headers on the Streamable HTTP transport.